Requests about post-quantum readiness, a cryptographic inventory or a CBOM (cryptographic bill of materials) are among the cases that the Qrp plugin's Claude marketplace listing assigns to one of its components. That component, the listing says, goes through a codebase, lists the cryptography a quantum computer would break, and also reports whatever it was unable to read. Its name is pqc-scan.